# Questions and answers: keyboard, touch and screen reader checks in accessibility-review

*What brings the skill into play?*
The accessibility-review skill in Anthropic's Design plugin runs a WCAG 2.1 AA accessibility audit. Asking "is this accessible?", "check a11y" or "audit accessibility" triggers it. So does a pre-handoff design review of color contrast, keyboard navigation, touch target size or screen reader behavior.

*Which criteria cover keyboard and touch?*
They sit under the Operable heading of the skill's quick reference. Criterion 2.1.1 says all functionality is available via keyboard, 2.4.3 covers logical focus order, and 2.4.7 covers a visible focus indicator. For touch, the skill lists 2.5.5 with a minimum target of 44x44 CSS pixels.

*How does the report record keyboard and screen reader behavior?*
The output template has a table for each:

```markdown
| Element | Tab Order | Enter/Space | Escape | Arrow Keys |
|---|---|---|---|---|

| Element | Announced As | Issue |
|---|---|---|
```

The first captures an element's tab order and its response to each key. The second captures what the screen reader says and any problem with it.

*What else does the template hold?*
A color contrast table gives each element's foreground, background, ratio, required ratio and pass or fail result. A priority fixes list then ranks the work from critical through major to minor.

*Can Claude read measurements from Figma?*
When a design tool is connected, the skill directs Claude to inspect touch targets, font sizes and color values directly from Figma. It also directs Claude to check the design spec for component ARIA roles and keyboard behavior.